Running Claude Science code on your own computer, which is the best choice for keeping data loaded longer, starts in the Claude desktop app, available at https://claude.com/download. Select **Science** in the app's sidebar, or go to **Settings > Capabilities** when the sidebar has no such entry. Under the heading **Your computer**, turn on the switch named **Let Claude Science run code on this computer**.